A refresh token can end up on a developer's computer even when Claude Desktop on 3P leaves credentials with the operating system's Microsoft Entra broker. One way is through the terminal tool, which has no access to the broker. If an administrator lets it sign in with the browser in place of the broker, it can keep a refresh token locally. That tool is Claude Code in the terminal.